**Q: At which point does a GitHub repo enter the picture with Claude Managed Agents? I've got an agent and an environment in Go and nothing mentions my code yet.**

It enters at session creation. `client.Beta.Sessions.New` (beta namespace) takes `anthropic.BetaSessionNewParams`, and its `Resources` field lists what to mount. It sits next to `Agent` (an agent that already exists), `EnvironmentID`, and `VaultIDs` (vaults holding MCP credentials):

```go
session, err := client.Beta.Sessions.New(ctx, anthropic.BetaSessionNewParams{
    Agent:         anthropic.BetaSessionNewParamsAgentUnion{OfString: anthropic.String(agent.ID)},
    EnvironmentID: environment.ID,
    VaultIDs:      []string{vault.ID},
    Resources: []anthropic.BetaSessionNewParamsResourceUnion{{
        OfGitHubRepository: &anthropic.BetaManagedAgentsGitHubRepositoryResourceParams{
            URL:                "https://github.com/org/repo",
            MountPath:          anthropic.String("/workspace/repo"),
            AuthorizationToken: "ghp_your_github_token",
        },
    }},
})
```

Each element of `Resources` is a union, and `OfGitHubRepository` is the variant for a repository.